Priya, a self-employed translator, opens a chat with Claude and starts typing invoice amounts from memory, one line at a time. After ten lines she wonders whether there is a faster way to hand over a whole year of billing.

For Claude to organize her business finances, the required context is a spreadsheet or CSV file (a plain-text table of comma-separated values) that contains the invoice data. Priya can attach it in either of two ways. She can click the (+) in the chat bar and browse her files to pick the invoice file, or she can drag the file and drop it into the chat box area. Once the records are uploaded, Claude can analyze and organize them and then add spreadsheet features that make the data easy to understand.